**From a back-end developer with existing route conventions**

*Is `/auth/claude` something Anthropic hosts? Our auth routes live under `/login/`, so I want to know what that path represents.*

Anthropic doesn't host it. `/auth/claude` is the sample value of the `href` in Anthropic's HTML for the Claude sign-in button, and it stands for the route on your own back end that starts the sign-in:

```html
<a class="claude-button" href="/auth/claude">
  <!-- Claude logo SVG -->
  Sign in with Claude
</a>
```

Point the `href` at the route that does this job in your app. If yours is `/login/claude`, write `href="/login/claude"`. The button belongs to Claude Platform OAuth, a Beta Service whose endpoints, parameters and behavior can change, and which might not be suitable for production use.